# Typed requests and local schema validation in the Claude Java SDK

Structured outputs constrain Claude's reply to JSON matching a schema. In Java, that schema can come from an ordinary class. Calling `outputConfig()` with a class object on `MessageCreateParams.builder()` causes the SDK to derive a JSON schema from the class and validate it. The call also changes the types downstream: `build()` yields a `StructuredMessageCreateParams<T>`, and sending those parameters returns a `StructuredMessage<T>`.

```java
static class BookRecord {
    public String title;
    public String author;
    public boolean in_print;
}

void main() throws Exception {
    AnthropicClient client = AnthropicOkHttpClient.fromEnv();

    StructuredMessageCreateParams<BookRecord> params = MessageCreateParams.builder()
        .model(Model.CLAUDE_OPUS_5_6)
        .maxTokens(1024)
        .addUserMessage("Catalog this: Harbor Lights by Ana Ruiz, still in print.")
        .outputConfig(BookRecord.class)
        .build();

    StructuredMessage<BookRecord> response = client.messages().create(params);
    BookRecord book = response.content().stream()
        .flatMap(block -> block.text().stream())
        .findFirst().orElseThrow().text();
}
```

The last statement contains two calls named `text()`. The first, inside `flatMap`, selects the text blocks from the content list. The second, at the end of the chain, hands back the parsed object, which is why its result can be assigned to a `BookRecord`.

Two rules shape how such a class is written. The first concerns placement: a schema class should be either top-level or a `static` nested class, as `BookRecord` is above. The second concerns constraints. The API does not support every schema constraint, and the SDKs differ in their handling of the derived schema. The helpers for TypeScript, C#, Go (where struct schemas are in beta) and PHP transform it. Java leaves the schema untransformed, and its local validation rejects any constraint that the API does not support.